**In my agent loop, counting back N turns is awkward. Is there another spot to cut for compaction that doesn't break kept thinking?**

Use the boundary of a request you already sent. With keep-tail compaction (beta, header `compact-2026-09-04`, Claude Messages API), older messages are summarized while recent ones stay word for word. If you return thinking blocks on a model with preserved thinking, a cut at the end of an earlier request satisfies the condition on where the cut may fall. Compact exactly that request's `messages`, and keep everything the history has gained since. A Python sketch:

```python
older = list(history)  # the messages this request sends
# ...make the request; history keeps growing...
recent = history[len(older):]
```

Send `older` in the compaction request, then place the returned block ahead of `recent`. The remaining conditions for kept thinking still apply.